**Where guidance on scaffolding a Claude Code plugin lives**

A user who asks to "scaffold a plugin", "set up plugin.json", "configure auto-discovery" or "add commands/agents/skills/hooks" is making the kind of request that one Anthropic skill lists in its description. The same description names the phrases "create a plugin" and "use ${CLAUDE_PLUGIN_ROOT}", along with questions about how to lay out plugin directories, configure the manifest, name files and follow architecture best practices. That skill is `plugin-structure` (version 0.1.0). It ships with the plugin-dev plugin, at `plugins/plugin-dev/skills/plugin-structure/SKILL.md` in the anthropics/claude-plugins-official repository on GitHub.